**Briefing: AI Search Visibility by Markifact**

AI Search Visibility by Markifact is a plugin listed in the Claude marketplace, at claude.com/marketplace/plugins/ai-search-visibility-by-markifact. Its stated purpose is to let a user measure and improve AI search visibility while working in Claude. In Markifact's listing, AI search visibility covers what AI products say about a brand, together with AI citations, AI crawlers and clicks from AI search features.

The listing credits the work to a component that it calls Markifact's AI Search Visibility MCP. Markifact describes three things that this component does.

First, it checks answers. According to Markifact, the MCP looks at how five AI products respond about the user's brand: ChatGPT, Gemini, Perplexity, Claude and Google AI Mode. Claude therefore appears in two roles, as the place where the plugin is used and as one of the products whose answers about the brand are checked.

Second, it tracks AI citations and AI crawlers. Markifact says that the MCP does this tracking with Microsoft Clarity.

Third, it reports clicks. The listing states that the MCP reports AI Overviews and AI Mode clicks, and that these figures come from Search Console.

AI Mode is named in two of the three functions. Google AI Mode is among the products whose answers are checked, and AI Mode clicks are among the figures reported from Search Console. All three capabilities are Markifact's own description of its plugin.